**Sample JSON for replying to a custom tool call, please.** *Claude Managed Agents, an inventory lookup that my own backend runs.*

Send a `user.custom_tool_result` event to the session. This is the pattern in the Managed Agents beta:

```json
{
  "type": "user.custom_tool_result",
  "custom_tool_use_id": "sevt_abc123",
  "content": [{ "type": "text", "text": "Result data" }],
  "is_error": false
}
```

Replace `sevt_abc123` with the ID of the tool use that you are answering, since `custom_tool_use_id` is the field that names it. Your lookup's output goes into `content` as a text block in place of "Result data". The `is_error` boolean is `false` here, as it would be for a lookup that worked. In Python and TypeScript, the method for sending session events is `client.beta.sessions.events.send`.